**Keeping later turns in place with client-side fallback**

After a refusal has been answered by a different Claude model, the next turns should go to that answering model and not to the one that declined. The two forms of fallback on Claude Platform each handle this their own way. An application on server-side fallback gets sticky routing. For an application that uses client-side fallback, the thing that keeps the conversation on the model that answered is called its fallback state.